The internal-investigation skill of Anthropic's employment-legal plugin (claude-for-legal repository) carries a warning headed "Distribution discipline." Every file it creates, including log entries, memo drafts, audience summaries and document notes, inherits the privilege and confidentiality status of the underlying investigation. Distribution beyond the privilege circle can waive privilege over the entire investigation. The skill gives three examples: forwarding to non-attorneys outside the investigation team, cc'ing HR without scoping, and handing files to the business side.